A platform engineer has dozens of internal functions an AI agent could call, and she dreads hand-writing the logic that picks the right one each time. Pendo had a larger version of this problem with its Novus product. The company collects billions of data points daily and trillions in total, and it needed the agent to manage its own tool searching and routing across more than 150 tools without Pendo defining every decision path. Zain Lakhani, Pendo's Chief AI Officer, said that with other providers Pendo had to build that routing logic itself. Of Pendo's experience on Claude Managed Agents, he said: "With Claude, we gave it 150 tools and said, 'Here's what to call when.' It handled it."